The wall display in a drone-mapping company's office should show what instruction packages the survey agents have available and which revisions exist. It must only look, never change anything, so the developer wants the exact list of calls that its small client may make.

Those packages are skills for Claude Managed Agents, managed through Claude Platform's Skills API. The API has four read operations, and all of them use `GET`:

```
GET /v1/skills                              List Skills
GET /v1/skills/{id}                         Get Skill
GET /v1/skills/{id}/versions                List Versions
GET /v1/skills/{id}/versions/{version}      Get Version
```

There is a list call and a single-item call at each level, one pair for skills and one pair for a skill's versions. The API's other four operations create with `POST` or remove with `DELETE`, so a client limited to `GET` covers every read and none of those changes.